Official Model Context Protocol (MCP) SDKs are meant to look recognisably alike from one language to the next without giving up each language's idioms. To support that, their maintainers receive recommended patterns on error handling, deprecation, versioning, extension packaging, and the shape of the API surface. Per-SDK maintainers treat these recommendations as advice rather than as rules. They come from the MCP SDK Working Group, which agrees on this cross-SDK design guidance through working group consensus.